A customer of a marketing analytics product keeps production and experimental agents in separate Anthropic workspaces. They ask the vendor to let only the production group query campaign data through the vendor's MCP server.

The vendor can read this from the workload authorization grant, the short-lived JWT that Anthropic sends for agents in Claude Managed Agents. Grants are in beta and available by request. Anthropic sets `workspace` to the ID of the workspace that the session runs in, and sets `platform` to `managed_agents`:

```json
{
  "workspace": "wrkspc_01JwQvzr7rXLA5AGx3HKfFUJ",
  "platform": "managed_agents"
}
```

The authorization server compares `workspace` with the customer's policy before issuing a token. A server that checks only the issuer lets every agent in the customer's organization get access.